A developer who sizes documents with the rule that a million tokens holds about 750k words is using the figure for Claude models older than Opus 4.7. Applied to the 1M-token context window of Claude Opus 4.7, that rule overestimates capacity, since the window holds roughly 555k words, or about 2.5M Unicode characters. The difference comes from the current tokenizer, which first arrived with Opus 4.7.